Five tools are listed for working with Bota device recordings in Claude: `search`, `fetch`, `list_recordings`, `get_recording_audio` and `get_recording_media`. Together they make up the tool set of a Claude marketplace plugin for searching, reading and playing back those recordings and their transcripts, called Bota.